If a project's Claude batches run on `claude-haiku-5-5`, `claude-sonnet-5-5` or `claude-sonnet-5-6`, its model is covered. The same holds for `claude-opus-5`, `claude-opus-5-5` and `claude-opus-5-6`; for `claude-fable-5`, `claude-fable-5-1` and `claude-fable-5-2`; and for `claude-mythos-5`, `claude-mythos-5-1` and `claude-mythos-5-2`. All twelve are listed as supported for collecting classifier-declined requests from a Message Batch and resubmitting them to another model, the pattern Anthropic calls retrying refused batch requests.